A property-management app sends maintenance requests to agents on self-hosted Claude Managed Agents. Its operator stopped those clients to restore a database backup, and the server and sandboxes have now been started. Requests are piling up, and he needs a simple way to decide whether to let traffic back in.

The check for a restored deployment is a real piece of agent work. Start a session and ask the agent to run a command. For example, he could ask it to list a directory.

The result decides what happens to the clients:

- If the command runs, start the clients again.
- If it doesn't run, leave the clients stopped and troubleshoot the deployment.

So the maintenance app stays disconnected until he has seen an agent run a command on the restored deployment.